Product counsel at a media startup hears in a planning meeting that engineers want to tailor content suggestions from how users behave. He wants a quick privacy read and needs to know what to type. In Anthropic's privacy-legal plugin (repository anthropics/claude-for-legal), the use-case-triage skill is invoked with its command followed by a description of the data processing activity or feature:

```
/privacy-legal:use-case-triage "New feature that uses behavioral data to personalize content recommendations"
```

The skill is meant for requests such as "does this need a PIA" (a privacy impact assessment), "triage this feature", "privacy check on X" and "is this okay from a privacy perspective". It also fits when someone describes a new data processing activity, a product feature or a vendor relationship, so he could use the same command when a new vendor is proposed.